`workflow_run.created`, `workflow_run.phase_started` and `workflow_run.status_ended` let a Python client track workflow runs (executions of agent-written multi-agent programs) in Claude Managed Agents (beta). The first supplies the run's ID, name and `phases`. The second names a phase by `workflow_run_phase_id`, so look up its name and fall back to the ID if the lookup misses. The third closes the run, with `event.result.type` telling how it ended. Here `stream` is the session's open event stream.

```python
open_runs, phase_names = {}, {}
for event in stream:
    match event.type:
        case "workflow_run.created":
            open_runs[event.workflow_run_id] = event.name
            for phase in event.phases:
                phase_names[event.workflow_run_id, phase.id] = phase.name
        case "workflow_run.phase_started":
            phase_id = event.workflow_run_phase_id
            print(phase_names.get((event.workflow_run_id, phase_id), phase_id))
        case "workflow_run.status_ended":
            open_runs.pop(event.workflow_run_id, None)
            print(event.result.type)
```